**Q: Once someone types a prompt into Spring.new, what jobs does Claude actually do?**

Anthropic's customer story lists five ways that Spring.new's app-building platform uses Claude's agentic capabilities, without naming a model version:

- **Context Analysis:** Claude examines prompts and gathers context from integrated sources like Google Sheets.
- **Architecture Planning:** It creates detailed blueprints with component flowcharts and data flows.
- **Multi-Integration Development:** It connects with 200+ business tools, including CRMs and project management platforms.
- **Iterative Enhancement:** Users refine applications through natural language while Claude maintains functionality.
- **Error Resolution:** Claude identifies and fixes application errors automatically.

Spring.new runs Claude on Google Cloud's Vertex AI.